**Minimum Claude Code version for plugin monitors**

Plugin monitors, which are background shell commands that notify Claude of their output, require Claude Code v2.1.310 or later in certain setups. Those setups are Amazon Bedrock, Claude Platform on AWS, Google Cloud's Agent Platform, and Microsoft Foundry, plus any session where `DISABLE_TELEMETRY` or `CLAUDE_CODE_DISABLE_NONESSENTIAL_TRAFFIC` is set. The requirement applies when feature-flag fetching is off.